Mary is a plugin listed in the Claude Marketplace at claude.com/marketplace/plugins/mary. Its tagline reads "Organise, extract, draft, and verify the facts of your matter." The listing says that Mary lets users extract, interrogate and verify the complete fact record of a matter, and that they can do this work directly from Claude. An "Add to Claude" link appears on the listing page.